Google Workspace must not be used as the identity provider for Claude Desktop gateway single sign-on, the setup in which users sign in to an LLM gateway with their work accounts. Google's token endpoint requires a client secret even when the client is of the **Desktop app** type, and Claude Desktop doesn't send a client secret in this sign-in. An organization that wants users to sign in with Google should use a gateway that runs its own sign-in, such as a Claude apps gateway.